`sessionId` is an option in the Claude Agent SDK for TypeScript that specifies a custom UUID for a conversation. Version 0.2.33 added it. Conversations otherwise receive an auto-generated identifier, and the option lets the caller supply its own UUID in place of the generated one. The value goes in the options under this key:

```ts
sessionId: '550e8400-e29b-41d4-a716-446655440000'
```